**Curious about data handling: what happens on Anthropic's end to the webpage content Claude sees during browser use?**

Anthropic does not retain page content beyond standard API handling. The browser use tool (`browser_toolset_20260801`) is a client-side tool, so Anthropic doesn't run the browser actions either. Your application performs them in its own browser and sends the results back in its API requests.

On zero data retention (ZDR), the feature is marked eligible. That eligibility carries one condition to keep in mind: restrictions apply to Covered Models, so check whether the model you plan to use falls into that group.